Ninety days is the limit: once the last-verified date is more than 90 days old, the list counts as stale and every entry needs verification before reliance. The stated reason is that an outdated watch list does more harm than having none, since it appears current while being wrong. A companion rule says that changing any entry means refreshing the date at the top as well. These rules govern the Privacy Currency Watch, the list of fast-moving privacy law areas in the privacy-legal plugin of Anthropic's claude-for-legal repository.